A timeline tool replays long Claude Code sessions. Partway through one, the flow breaks: two bracketed notes appear, and some history the client resent is absent. The developer suspects a pagination bug.

This is how the Claude Compliance API's local session messages endpoint (Claude Enterprise, sessions on users' machines) represents rewritten history. When the client rewrites or compacts its conversation history mid-session, for example after context compaction, the transcript inserts a marker message there and continues with the new content the client sent.

One condition changes what follows. If the organization has a finite retention period and the new content includes assistant messages, the transcript withholds that content up to and including its last assistant message. A second marker notes this. Only the user messages after that point appear, followed by the rest of the session. Both markers have `provenance.type` of `synthetic_marker`, which the timeline can render as a break.